A university librarian relies on a catalogue search tool that a former student connected to Claude.ai. She hears that the connection method it uses is being deprecated and worries that the tool will simply stop one morning.

The tool is an MCP (Model Context Protocol) server running over SSE (Server-Sent Events). According to the draft SSE deprecation announcement in the GitHub repository anthropics/claude-ai-mcp, SSE servers will continue to work with Claude.ai. The draft warns, however, that they may experience reduced functionality over time, and it names two effects: reduced session persistence and more frequent re-initialization. The background it gives is that Claude.ai's MCP integration is optimizing for Streamable HTTP as the primary transport.

So the draft describes possible gradual degradation, and for existing SSE servers it suggests considering migration to Streamable HTTP. Its status is "Draft - needs comms review".